After a product launch wraps up, Elena, an operations analyst, has two cleanup jobs. She needs to remove the set of access that Claude had in the launch's Slack channel, and she needs to swap a connector in the set that the sales channel uses. She would like to script both.

Both jobs have to be done by hand in claude.ai. Each set is a Claude Tag Bundle, a named set of access (connectors, Plugins, repositories, credentials, and domains) that Claude can use in a Slack channel or a Slack workspace. The Anthropic Terraform provider's documentation for `anthropic_beta_claude_tag_bundle` divides the operations this way:

- Creating and editing a Bundle works in claude.ai or through the API.
- Changing a Bundle's connectors or deleting the Bundle works only in claude.ai.

Elena therefore opens claude.ai to delete the launch Bundle and to change the sales Bundle's connector.